**How to summarize a project handover folder with Claude in Python, using inline text**

A departing colleague leaves `brief.docx`, `budget.xlsx`, `todo.md` and `contacts.csv`. All four can reach the Claude Messages API as ordinary message text, without a Files API upload or a `file_id`.

**Step 1: convert the Office files.** The `document` content block does not support .docx or .xlsx, so turn each into plain text first. If the Word brief contains images, take a different path and convert it to PDF. Claude's PDF support parses images and lets you use citations from the PDF.

**Step 2: leave the plain text files alone.** The .md and .csv files need no conversion.

**Step 3: read a file and send it.** Save the text as `document.txt`, or change the filename below.

```python
client = anthropic.Anthropic()

with open("document.txt") as f:
    text_content = f.read()

response = client.messages.create(
    model="claude-opus-5-6",
    max_tokens=1024,
    messages=[{
        "role": "user",
        "content": [{
            "type": "text",
            "text": f"""Here's the document content:

{text_content}

Please summarize this document.""",
        }],
    }],
)

for block in response.content:
    if block.type == "text":
        print(block.text)
```

**Variations.** If you expect to ask about `todo.md` or `contacts.csv` many times, you can upload either through the Files API instead. Declare the content type as `text/plain` explicitly, then reference the upload in a `document` block. If you want the CSV analyzed as a dataset instead of read as text, upload it for the code execution tool and point to it with a `container_upload` block.